**What's the full checklist for stopping a Claude Enterprise MCP tunnel on a Docker Compose host? I don't want anything left running or scheduled.**

Work from the install's deployment directory and cover three items.

First, stop the tunnel client and remove the containers:

```bash
docker compose stop tunnel-client && docker compose down
```

Second, if this install has a daily renewal in the host's schedule, remove it.

Third, run `docker compose ls -a`. For every other project it lists from this directory, repeat the stop command with `-p <name>` placed after `docker compose` in both halves:

```bash
docker compose -p <name> stop tunnel-client && docker compose -p <name> down
```